**Our infra repo is one big Terraform root on version 1.4. Can I add the Claude EFS bucket file next to our other `.tf` files?**

No, and 1.4 is too old as well. The setup file for an Enterprise Frontier Safeguards (EFS) customer-held S3 bucket needs Terraform 1.5 or later and the `hashicorp/aws` provider 5.x or 6.x:

```hcl
terraform {
  required_version = ">= 1.5.0"
  required_providers {
    aws = {
      source  = "hashicorp/aws"
      version = ">= 5.0, <= 6.75.0"
    }
  }
}
```

Test any provider version outside that range first. Put the file in a directory that holds nothing else, with a separate directory for each bucket. Apply it unmodified, using credentials for the AWS account that will own the bucket, and read every plan before you apply it.